**A message captured under a 90-day setting**

Say a message from a Claude Code session on a user's machine was captured while its Claude Enterprise organization kept conversations for 90 days. Once those days pass, the message has expired, and raising the setting to three years afterward does not return it, because storage length is fixed at capture. Lowering the setting works faster: the Compliance API's local session endpoints stop serving anything older than the new value as soon as it changes. The setting behind both effects is the custom conversation retention period.